AWS KMS and Azure Key Vault are two of the services that can hold a key for customer-managed encryption keys (CMEK), the feature where Anthropic encrypts certain data at rest with a key the customer controls. Each of the two serves the same pair of products: Claude Platform and Claude Enterprise. Both services have a CMEK setup page of their own. Claude Platform on AWS also uses AWS KMS, but it follows a separate setup page.